**Q: Which PyJWT options should I pass to validate an access token in a Python MCP server?**

The Python example in the Model Context Protocol (MCP) authorization guide makes this call inside `verify_token`:

```python
claims = jwt.decode(
    token,
    signing_key,
    algorithms=["RS256"],
    issuer=ISSUER,
    audience=MCP_SERVER_URL,
    leeway=30,
    options={"require": ["exp"]},
)
```

It checks the token's signature, issuer, audience, and lifetime. `signing_key` comes from PyJWT's `PyJWKClient`, `ISSUER` is the exact `issuer` from the authorization server's metadata, and `MCP_SERVER_URL` is the server's URL, `http://localhost:3000/mcp`. Two values may need changing. If your authorization server signs with something other than RS256, swap the algorithm, and the published keys must then have an `alg` value. If it puts its own identifier in `aud`, use that as `audience`.